**If a response has more than one tool call, do I send a separate message for each result? Python SDK, thinking enabled.**

Send one user message holding a `tool_result` block for every `tool_use` block. A Claude API loop pass looks like this, where `send()` makes the request and `RECORDS` is a lookup dictionary:

```python
while True:
    response = send()
    messages.append({"role": "assistant", "content": response.content})
    if response.stop_reason != "tool_use":
        break
    results = [
        {
            "type": "tool_result",
            "tool_use_id": block.id,
            "content": RECORDS.get(str(block.input["id"]), "Not found"),
        }
        for block in response.content
        if block.type == "tool_use"
    ]
    messages.append({"role": "user", "content": results})
```

The assistant message goes in first, thinking blocks included, and `tool_use_id` matches each result to its call. Editing or rebuilding thinking blocks causes a 400 error.